A shift-scheduling assistant has passed its dry run: a second Claude organization owned by the developer approved the app, and the Console shows that organization paying. Now a real warehouse operator is ready to connect.

One step remains in Linked billing, the Claude Platform OAuth beta that charges Claude API requests to a customer's organization. Until an app is live, only people on its **Test users** list can link it. Once the test works, the developer publishes the app, which lets customers link it.

A working test means that the Claude Console lists the test customer under **Linked customers** on the app's **Overview** tab, and that the test customer's Linked platforms page shows the app's spend. Before real customers arrive, the product should also tell them who can approve and what they will be billed for.